Phrases like "pans left", "tracking shot" and "slowly zooms in" tell a video model how the camera should move, and they do not work equally well across the models in the QuickDesign CLI. The QuickDesign skill says they work better in one model than in Seedance, because explicit direction yields cleaner cinematic motion from it. That model is Kling 3 Pro.